**Instagram Insights – Automations.app: Scope and Design**

Instagram Insights – Automations.app is a plugin listed in the Claude marketplace. Its subject is Instagram Insights, the analytics data for Instagram accounts, and it is intended for professional accounts. According to its marketplace listing, the plugin's analysis spans three content formats (Reels, Stories and carousels) and four measures of performance (reach, engagement, retention and follower growth).

The plugin is made up of nine skills, each a named unit that handles one kind of task. All nine are read-only, and their stated purposes are reporting and experiments. They draw on two kinds of input: authorized exports, and data that is already available in the user's host.

Two of the skills show how the broad scope is divided into narrower jobs. The first, `instagram-audience-growth`, concentrates on the people who follow an account. Working from authorized Instagram Insights, it reports follower growth, audience activity and actionable cohort trends, where a cohort is a group within the audience.

The second, `instagram-carousel-performance`, concentrates on one content format. It evaluates four aspects of Instagram carousels: their reach, their saves, their shares and their creative structure. Three of those aspects are measures of how a carousel performed, while creative structure concerns how the carousel was put together.

Each of these two skills picks up an item from the plugin's overall coverage. Follower growth is the starting point of `instagram-audience-growth`, and carousels are the whole subject of `instagram-carousel-performance`.